# Questions and answers: juggling several jobs in Claude Code

**I want to try a second approach without leaving my conversation. What do I run?**
Use `/fork`. It makes a copy of the current conversation as a new background session, and you keep working where you are. `/fork try a caching approach` sets the copy working right away.

**I ran `/fork` with no prompt, and the copy isn't doing anything. Why?**
A copy created without a prompt waits in agent view for its first one. If agent view is turned off, `/fork` starts a forked subagent instead of a background session.

**Can the answer come back into this conversation?**
That is the job of `/subtask`, which hands a side task to a subagent and returns the result here. If you would like to move into a copy yourself, `/branch` does that.

**The side job is web research. Is there a dedicated command?**
Yes. `/deep-research <question>` is a workflow that spreads web searches across your question, fetches and cross-checks the sources, and produces a synthesized report with citations.

**How do I cut down what's on screen?**
Toggle the focus view with `/focus`. It keeps only your last prompt, a one-line summary of tool calls with edit diffstats, and the final response. In the terminal it needs fullscreen rendering and carries over across sessions, unless the `viewMode` setting overrides it. From a Remote Control client it applies to the current session only and needs Claude Code v2.1.281 or later.